Nadia, a QA engineer whose team runs Playwright suites, has just linked her test data to Claude Code. She wants to know whether the link works and which projects she can reach.

The testdino-health skill covers this. It is part of the TestDino plugin in the anthropics/claude-plugins-community GitHub repository. TestDino's plugins connect Playwright, CI/CD and AI coding agents to test data through the TestDino MCP server. The skill is used when a user wants to check TestDino connection status, validate their personal access token (PAT), discover available organizations and projects, or find the right `projectId`, the value that identifies a project in follow-up prompts.

The plugin's README suggests this prompt, sent in a new chat, to verify access:

```text
Use the TestDino connector. Call health and tell me which projects I have access to.
```

According to the README, Nadia should get back her identity, connector scope and `projectId` values.